**`a background session started from here isn't --bare, so it can't use this session's API key`**

This Claude Code message relates to bare mode, which the text refers to by the flag `--bare`. It describes the background session that would be started from your current session. That new background session is not `--bare`, and for that reason it cannot use the API key that the current session uses.